**Stopping a stray keypress from answering a Claude Code prompt**

Switching back to a terminal from another window can send an unintended key to whatever prompt is waiting there. Claude Code 2.1.281 (September 23, 2026) guarded one prompt against this: its options ignored input for a brief time once the terminal window had focus again, so a key hit during the switch selected nothing. The prompt that received this protection was the Remote Control confirmation.